The QA lead for a fitness studio's iPhone app learns that the team plans to move to a newer release of the library behind its live workout meetings. He wants to know which parts of the interface may have shifted since the code was written.

The Zoom plugin, a partner-built Claude plugin in the anthropics/knowledge-work-plugins GitHub repository, addresses this in its iOS Reference Map for the Zoom Meeting SDK. Under the heading "Drift Signals to Watch", the map names two kinds of change:

- New AI Companion and smart summary handlers.
- Category-level method movement between releases.

The second signal relates to something the map lists as a notable API surface area, the `MobileRTCMeetingService` category extensions. He adds two checks to the upgrade plan: look for newly added AI Companion and smart summary handlers, and confirm whether methods the app calls have moved between categories.